Moving computer use off a beta header on the Claude API means adopting the stable successor, `computer_toolset_20260801`, which needs no header. The beta versions it succeeds each have their own requirement: `computer_20250124` pairs with `computer-use-2025-01-24`, and `computer_20251124` pairs with `computer-use-2025-11-24`. Those two are available only as far as the models listed for them go. In every version your application executes the calls. Browser use has no such predecessors, since it begins with `browser_toolset_20260801`.